`repo:my-org/my-repo:ref:refs/heads/main` is an example of a safe `subject_prefix` for a GitHub Actions workload on a Claude Workload Identity Federation rule with the `org:admin` scope: it pins the subject to a protected branch. The value has no trailing `*`, so it is an exact match. Compare `repo:my-org/my-repo:*`, whose wildcard also matches `pull_request` runs, including runs triggered from forks. Under that pattern, anyone who can open a pull request against the repository can mint an `org:admin` token.